**Code -32602 in reply to an invalid MCP tool argument**

When a Model Context Protocol (MCP) server answers a `tools/call` request that has an invalid argument, such as a past `departureDate` sent to `book_flight`, with the JSON-RPC error below, it is reporting a Protocol Error:

```typescript
response: {
  ...
  error: {
    code: -32602,
    message: "Invalid params"
  }
}
```

This shape, an `error` object with code `-32602` and the message "Invalid params", is the "before" case in SEP-1303, the proposal to treat input validation errors as Tool Execution Errors. That proposal was created 2025-08-05 and has Final status, so protocol changes made after finalization are found in the current MCP specification rather than in the SEP.